**Where do I generate an API key for Claude Models on Google Cloud (Anthropic managed)?**

*I've used the first-party Claude API with keys before. I want one for my app and an Admin API key for managing workspaces.*

You won't create either one. Claude Models on Google Cloud (Anthropic managed) doesn't support API keys, and that includes Admin API keys. Requests authenticate with Google Cloud credentials instead.

The Admin API is still usable for workspaces on this offering. What changes is the credential: your admin tooling presents Google Cloud credentials in place of an Admin API key. Google Cloud handles access for this offering, so plan to change the authentication in both your app and any admin scripts that currently rely on keys.